**The app's page in the Claude Console**

The app's page in the Claude Console is where a developer finds the client ID and the redirect URI of an OAuth app used for Linked billing. Linked billing is the beta Claude API feature that bills requests to the Claude organization of a customer who approved the app. The sample code uses its own client ID and redirect URI, and the developer replaces both with the values from this page.